Archiving, deleting, forcing an update and reading the account each have named tools when Claude works with Faraday, a customer context platform. Two archive tools are listed, `archive_resource` and `archive_use_case`, along with three delete tools, `delete_resource`, `delete_upload` and `delete_webhook_endpoint`. The list also has `force_update_resource` and the read tool `get_account`. These seven appear among the tools of the Faraday connector in the Claude marketplace.